**Q: I expected to parse strict tool arguments out of Claude's text reply. Is that how it works?**

No text parsing is involved. On the Claude API, a call to a tool defined with `strict: true` arrives as a content block of type `tool_use`. The block carries the tool's `name` and the validated arguments in `input`, which you read in Python from `response.content[x].input`, where `x` is the block's position.

Asking `claude-opus-5-6` about the weather in San Francisco, with a strict `get_weather` tool, produces a block like this:

```json
{
  "type": "tool_use",
  "name": "get_weather",
  "input": {
    "location": "San Francisco, CA"
  }
}
```

The `input` is guaranteed to follow your `input_schema` when the stop reason is `tool_use`.